`skill.md` in the Managed Agents MCP server (TypeScript) quickstart contains a table of what the server deliberately does not expose as MCP tools. The project's CLAUDE.md names two kinds of thing in that table: destructive operations and secrets. It refers developers to this table in its guidance on adding a new tool to the server.